The "Prompt engineering interactive tutorial" is the course that Anthropic strongly recommends finishing before moving on to "Real world prompting". Both are in the GitHub repository anthropics/courses. Anthropic's reason for the recommendation is that the tutorial gives an in-depth exploration of various prompting techniques and includes hands-on exercises. The advice is addressed to anyone who has not yet gone through the tutorial.